Seeing `SKIP` on the `path` lines is normal when you test forward proxy use for an MCP tunnel client in Claude Enterprise, because the `auth` check is the one that tests the connection. What counts is that the forward proxy is named on a `path` line and that `OK` opens an `auth` line, for each of the two `relay.anthropic.com` hostnames. Output with that shape is a pass of the tunnel client's `doctor` check.